Agents that need credentials during a session can draw them from a vault, and that vault can be managed as code. In Terraform, the resource for this job is `anthropic_beta_vault`, described as "A vault that stores credentials for use by agents during sessions." It ships in the Anthropic Terraform provider, a public beta that `terraform init` installs from the Terraform Registry when a configuration uses `source = "anthropics/anthropic"`.